Thinking and acting across tool calls and subagents takes room, and Claude Opus 4.7 needs plenty of it when its token-spending setting, effort, is `xhigh` or `max`. About 64k tokens is a sensible first allowance, to be adjusted afterward for the workload. In a Messages API request, that allowance is the `max_tokens` parameter, sent alongside the level in `output_config.effort`.